**Are there real, working Claude skills I can look at before writing my own? And is it fine to just copy one?**

Anthropic's skills repository at github.com/anthropics/skills holds working skills that you're free to read and copy. Four of them, `brand-guidelines`, `internal-comms`, `pdf` and `skill-creator`, cover the common shapes, ranging from instructions only to instructions with reference files and scripts.

What you want from an example is its structure, not its contents. Retain the folder layout and the frontmatter (the block at the top of `SKILL.md` that names and describes the skill), then swap the example's instructions for your own. Make sure your skill's directory name matches the `name` field in `SKILL.md`.